**Extra files in the folder that is being replaced**

Besides `settings.json`, Hannah's operations team keeps a few files of its own in `/etc/claude-desktop-ssh` on a host that serves Claude Desktop SSH remote sessions. Hannah is replacing that folder after Claude Code failed to start, and she has built `/etc/claude-desktop-ssh.new` beside it. The quick route would be to copy the team's files straight across from the old folder.

She shouldn't. The folder is being replaced because another account may have been able to change what it holds, so its files aren't the ones to reuse. Hannah takes the files from the administrators' own copies, never from the old folder, and puts them into `/etc/claude-desktop-ssh.new` as root. She does this before the swap that moves the new folder to `/etc/claude-desktop-ssh` and keeps the old one as `/etc/claude-desktop-ssh.old`.